# What an update does to each field of a Claude Managed Agents agent

An agent in Claude Managed Agents (beta, header `managed-agents-2026-04-01`) is a reusable, versioned configuration: a model, a system prompt, tools, MCP servers and skills. Updating it produces a new version whenever the configuration changes. The effect of the request depends on which fields it contains and what kind of field each one is.

A field that the request never mentions is preserved. To rename an agent, send `name` and nothing else.

The fields `model`, `system`, `name` and `description` take the new value in place of the old one. Two of them can also be emptied: passing `null` (`None` in Python) clears `system` or `description`. The other two cannot, since no agent exists without a `model` and a `name`.

The `model` field needs more care, because it can be an object with several settings. A supplied `model` replaces the stored object whole, and settings left out of it are lost. An agent whose `inference_geo` pinned it to one inference geo loses that pin if the new `model` lacks the field. Only `effort` follows a different rule. With the same model `id`, an omitted `effort` stays at the stored level. With a different `id`, it resets to the new model's default.

Array fields (`tools`, `mcp_servers`, `skills`) are never appended to. The array in the request fully replaces the stored array, and either an empty array or `null` clears it.

```python
updated_agent = client.beta.agents.update(
    agent.id,
    description=None,
    skills=[],
)
```

This Python SDK call clears the description and the skills and leaves every other field as it was. It would be rejected if the agent were archived, because the API accepts no updates to archived agents. On Amazon Bedrock, some Managed Agents behavior differs.